**Case study: the spreadsheet that the transcript never mentioned**

An engineer at a Claude Enterprise organization was validating an export built on the Compliance API. She picked a chat of her own in the unified Claude experience, in which she had attached a spreadsheet and the work had continued in the cloud, and looked for it in the exported data.

Her export used the two read-only remote session endpoints with a Compliance Access Key scoped to `read:compliance_user_data`. Remote sessions include Cowork sessions begun on claude.ai web or mobile and Claude Tag sessions begun in Slack. They run in Anthropic-managed environments rather than on a user's machine, except that Claude Tag sessions can also use a self-hosted runner pool. Coverage of some products is in beta.

`GET /v1/compliance/apps/sessions/remote` returned the session with `product_surface` set to `cowork_remote`. She fetched its transcript from `GET /v1/compliance/apps/sessions/remote/{session_id}/messages` and found her prompt with no attachment and no hint of one.

The export had no bug. When a chat continues in a remote session, the user messages in that session exclude attached files and long pasted text, and they usually do not show that anything was left out. The chat record lists those items in `files`.

She added the chat endpoints (Get chat messages), which are the intended route to a unified-experience chat, including the portion that ran in the cloud. The export then held most of that work twice, once as a chat and once as a session. She kept both copies, because the gap runs in both directions: the session can contain material that the chat lacks, just as the chat listed the file that the session omitted.